Slipping an operator note between Claude's ordinary reply and the person's next question breaks two conditions at once, and the Messages API answers with a 400 error. The note follows an `assistant` turn that doesn't end in a server tool result, and a `user` turn comes right behind it. Moving it after that `user` turn, at the end of `messages`, satisfies both checks; a turn of `tool_result` blocks counts as a `user` turn too. These are the placement rules for content-carrying mid-conversation system messages (`role: "system"` entries with `text`, `tool_addition` or `tool_removal` blocks) on supported models.